Every Friday a scheduled job on Claude Managed Agents drafts next week's delivery routes for a wholesale bakery. The dispatch screen unlocks the routes when the run's success webhook comes in, and dispatchers keep opening a page with nothing on it.

The webhook in question, `deployment_run.succeeded`, reports something narrower than finished work: the scheduled run created its session, the place where the agent then does the task. To track the route planning itself, take `data.deployment_run_id` from the event, fetch that deployment run, and read its `session_id`. Then subscribe to that session's events and follow the work there.

The dispatch screen can show "planning started" on `deployment_run.succeeded` and wait for the session's own progress before unlocking anything. This event is emitted for scheduled runs only, so a run triggered manually will not produce it.